A data engineer at a shipping firm is asked to approve a new way for analysts to run geographic queries through Claude. His first question is where the computation happens. The company's data sits in Snowflake, and he wants to know whether that platform would be doing the work.

With the CARTO MCP Server, which is listed in the Claude marketplace, queries run in the customer's connected data warehouse or lakehouse. CARTO names these examples: BigQuery, Snowflake, Databricks, Amazon Redshift, Oracle and PostgreSQL. The list is introduced with "such as", so these are examples of supported systems. Since Snowflake is among them, the engineer's answer is direct: once his Snowflake warehouse is connected to CARTO, the queries Claude issues through the server execute there. A team on Databricks or PostgreSQL would see its queries run in that system in the same way.